Either of two string checks flags a support email as urgent in the email-agent demo of `anthropics/claude-agent-sdk-demos`. One looks in `from_address` for `@bigclient.com`, `@enterprise.com` or `@fortune500.com`, all hard-coded. The other lowercases subject and body and looks for urgent, asap, critical, emergency, down, not working, broken, immediately, production issue, security breach, or data loss. Because the test is `text.includes(keyword)`, a substring match, "download" also matches "down". No AI call takes part in the decision. The TypeScript template for this one-click action is `label_urgent_customer_support`.